Two categories, one for biological reality (Type A) and one for technical capability (Type B), organize the full list of things a research project takes for granted. The list is meant to be complete, running from the project's start to its end, and Claude builds it together with the user. This work is Phase 2, Comprehensive Assumption Listing, of the Risk Assessment and Assumption Analysis skill that ships in the Bio-Research plugin from Anthropic.